**Q: I set `supports1m` for a model in Claude Desktop. Does the gateway need any change, or is that enough?**

The LLM gateway needs a change if it doesn't already allow one header value. Where you use `supports1m`, or mark a model as supporting 1M tokens in the gateway's model list, the gateway must accept the value `context-1m-2025-08-07` in the `anthropic-beta` request header:

```
anthropic-beta: context-1m-2025-08-07
```

A gateway that rejects the value keeps the session from using the 1M context window. Depending on the text of the `400` error it returns, the Claude Desktop session either resends the request without the value and assumes a 200K-token window, or the user's first message fails.